**I quit Claude Desktop to kill a task I didn't want, and when I opened the app the next morning it was running again. I thought quitting ended it?**

Quitting no longer ends it. Claude Desktop v19.39161.1 (December 17, 2026) changed how tasks and scheduled runs on your computer behave after an interruption. If a quit, an update or a crash cut one off within the last 24 hours, it continues when Claude starts again or when you open it. An overnight gap falls inside that window, which is why yours picked up again.

To end a task for good, press Stop. Do that before you quit, or press it now on the task that resumed.